**Which URL do I hit to change an existing memory in a Claude memory store?**

Send a POST request to the Claude API's Update a Memory endpoint, which is part of the beta memory stores API:

```
POST /v1/memory_stores/{memory_store_id}/memories/{memory_id}
```

The path needs two IDs. `memory_store_id` identifies the memory store that holds the memory and looks like `memstore_...`. `memory_id` identifies the memory that you want to update and looks like `mem_...`. The verb is POST, so use that even if you expected PUT or PATCH for an update. The new content, new path or precondition goes in the JSON body.